**Q: Cheat sheet, please: reading parsed structured output from a Claude message thread in Ruby, PHP, Go.**

Each SDK's helper for message threads (beta, header `message-threads-2026-08-12`; the server briefly stores the conversation) delivers it somewhere different.

- **Ruby:** hand `output_config: {format: MyModel}` to `thread(...)` when you build the helper. The result is `reply.parsed_output`.
- **PHP:** let `outputConfig` name a model class. Then `send()` populates `parsed` on the response's text blocks.
- **Go:** point `Params.OutputConfig.Format.Schema` at a struct. `Send` unmarshals the output into that struct.

One rule is shared by all three languages: the output format is set when the helper is created, and later turns on the thread can't change it.